"Build an MCP server" is a course on Claude Academy about creating a server for MCP, the open standard. Its lessons are followed by exactly one assessment, the course quiz, which is listed at 15 minutes and labeled "Quiz 1 of 1". The quiz comes directly after the final lesson, "Keep long-running MCP tools from timing out". The item after the quiz, and the last one in the course outline, is a completion badge.